Risky Auto mode actions can be checked by the provider that sits behind a gateway in third-party (3P) deployments of Claude Desktop. Doing so shares session details with that provider, for example folder paths and a user name. The option arrived on 2026-11-03 in v4.16336.0, was described as temporary, and is off by default. An administrator enables it with `inferenceGatewayAutoModeServerChecks`.